**A spending alert that went quiet**

A battery manufacturer on Claude Enterprise has an alert that fires when its research group's Claude spend passes a threshold. The query filters on `chat` and `cowork`. Since late December the alert has stayed silent, though researchers seem as busy as ever.

The filter may be missing a value. From December 18, 2026, some Claude Science plugin use counted under the `science` product instead of `chat`, `cowork`, or `chat_cowork_unified`. The change applied to the Usage and Cost Analytics API and to the usage and cost reports of the Claude Enterprise Analytics API.

Any product filter that lists one of those three values should add `science`. Earlier usage didn't move, so the old values stay in the filter. Because `science` also covers the Claude Science app, the new total can include that app's use, and the threshold may deserve a review.